**Keeping plugins but ignoring their tool lists**

Sofia manages Claude Code for a civil engineering firm. Her developers rely on several community plugins, and she is happy to keep them, but she doesn't want the list of tools that a plugin's author wrote into each skill or command to count. She has been editing those lines out by hand after every update.

The managed setting `allowManagedPermissionRulesOnly` does this as policy: Claude Code ignores the `allowed-tools` field in a plugin's skills and commands, apart from certain exempt sources. The setting doesn't stop a plugin from loading. If Sofia wants a particular plugin gone, she sets it to `false` in managed `enabledPlugins`, which blocks it at every scope and hides it.